A developer at a bicycle rental company has Claude answering customer questions, but customers ask which bikes are free right now and what events are happening in town this weekend. His workaround is to copy stock counts and news into the prompt by hand each morning.

What he needs is tool use, Claude's capability for extending its functionality with tools. The Claude Academy course "Building with the Claude API" teaches how to integrate these tool use capabilities in two forms: custom tools and web search. A custom tool suits the company's own availability lookup, and web search suits questions about local events. Implementing tool calling is among the skills the course sets out to teach.

He needs Python proficiency, basic JSON knowledge, and an Anthropic API key to take it. The course is marked as retiring soon.